**Building plugin evals from within a Claude Code session**

If you are already working with Claude in a session and have it start an eval suite for your plugin, expect printed instructions rather than blank case files. Those instructions describe the authoring interview, and the current session is the one that follows them. This is how `claude plugin eval init`, available in Claude Code v2.1.269 and newer, responds when the caller is Claude inside a session.